**Data controls API (beta): purpose and the two conditions it enforces**

The data controls API sets an encryption key and bucket on an end customer's user profile, which is how a platform using Enterprise Frontier Safeguards (EFS, beta) on Google Cloud serves a customer who needs their own bucket. The platform requests the full steps from its Anthropic account team before anything else. The API answers with a 400 error until both conditions hold:

* The end customer has proved that they own the Google Cloud project holding the key or bucket.
* Anthropic has approved the end customer.